**`Not logged in` with a quiet gateway log**

`Not logged in`, shown by Claude Code while the LLM gateway's log records nothing new, means that no gateway credential is in use. A login screen other than the **Sign in to your organization's gateway** screen points to the same cause. The first thing to check is whether the settings file or the variables arrived on the developer's machine. If the gateway log does show a `401`, the same message has a different cause.